# How to Initialise the Entity Compliance Tracker

Mode 1, called Initialise, is the setup routine of the entity-compliance skill in Anthropic's claude-for-legal corporate-legal plugin. It builds the tracker, a YAML file of entities and their filing deadlines. It is run when no tracker exists, or with `--rebuild` to regenerate one from scratch.

**1. Supply the entity list.** The skill directs Claude to read the entity table under `## Entity Management` in the plugin's `CLAUDE.md`. A table already populated from the org chart uploaded at cold-start (the plugin's first-run interview) is used directly. Otherwise you are asked to run the cold-start module or provide the list yourself.

**2. Expect to confirm each schedule.** Claude is told not to rely on a cached schedule, and each entity's current one is to be confirmed with the registered agent or the relevant Secretary of State. The skill's reason is that schedules change: some states move from fixed dates to anniversary-based schedules and back, fees are revised, and filing categories are reclassified.

**3. Provide the best evidence you have.** For every jurisdiction where an entity is registered, domestic or foreign, the first request is for a current compliance report from the registered agent, which the skill calls the most authoritative source. Without one, give what you know: filing type, due-date basis, last filed date and typical fee.

**4. Leave gaps open.** Whatever you cannot answer is flagged `unknown`, with no date filled in from a cached reference. Your next step is to check with the registered agent or Secretary of State.

**5. Describe any unlisted jurisdiction.** Where the skill's reference table has no entry, four questions follow: the type of filing, when it is due, the typical fee (approximate or "unknown"), and who your registered agent or local filing agent is there.